**Progress-update `thinking` blocks**

Progress-update `thinking` blocks carry the longer status updates that Claude Opus 5.6 gives while working, meaning those that run past a sentence or two. By default these blocks are empty. Shorter communication takes another route in the Claude API response: when the model is prompted for a plan and progress updates, the plan and most brief updates arrive as `text` blocks.